**Our admin key only pulls activity events, so can it sit in the repo?**

*The script uses a Console Admin API key for the Compliance API Activity Feed and nothing more. It's a private repository, and the key seems low-risk to me.*

Keep it out of the repository. Your script may use the key for one purpose, but a Console Admin API key (`sk-ant-admin01-...`) has a second role: the same key manages your Claude Console organization through the Admin API. Anyone holding it gets that access along with the Activity Feed.

Handle it as you would a production database credential, which is also how Compliance Access Keys should be treated. Put it in a secrets manager. It should never be committed to source control or written into SIEM forwarder configuration.